`session.status_idle` deserves a refusal branch in any Claude Managed Agents event handler. A refusal is a decline by a safety classifier. It ends the turn and the session goes idle, and this event is the one that reports it. When the event arrives, the handler should treat the turn as refused if `stop_reason.type` or `stop_details.type` is `refusal`. In sessions that use async tools, later idle events can repeat a refusal that was already reported.